An old support-ticket tagger at a bicycle retailer was written against a Claude 1 model and then shelved. A developer who inherits the repository wants to switch it back on and wonders whether the model named in its configuration is still an option.

It is not. Anthropic announced the deprecation of the Claude 1 models on September 4, 2024, and then retired the Claude 1 and Instant models on November 6, 2024. The September date was the announcement, and the November date was the retirement itself. The tagger needs a different model before it can run again. To choose one, the developer can use the Models API, which queries available models and validates model IDs. It has been available in the Claude API without a beta header since December 17, 2024.